**Blast Radius: trying it for one session**

Blast Radius is a Claude Code mod that holds risky Bash commands until the user picks Proceed or Cancel. Trying it takes four commands: clone the claude-code-playground repository, move into the folder that contains the mods, validate the plugin, and start Claude Code with the plugin directory. The `--plugin-dir` flag loads it for a single session.

```bash
git clone https://github.com/anthropics/claude-code-playground.git
cd claude-code-playground/claude-code/mods
claude plugin validate ./blast-radius
claude --plugin-dir ./blast-radius
```